A sailing school cancels its payment link with a weather-briefing writer in autumn and sets it up again in spring. The dashboard shows `connected`, but one server restored from a backup keeps failing, sometimes with `401` `authentication_error` and sometimes with `403` `user_profile_billing_not_authorized`.

The backup holds last season's token. Under Claude Platform OAuth linked billing (beta), a customer's access token works only for the connection that issued it. Once that connection ends, its token can get either error, even after the customer links again. Replace it with the new connection's access token.

If a `connected` customer is still refused, rule out a connection under about 10 seconds old. When the request is correct and neither an old token nor a new connection explains it, send a refused request's ID to Anthropic support or your Anthropic account team if you have one.